**Handover note: Claude Tag cleanup after the team merger**

Jonas, you take over from me on Thursday. Two Claude Tag tasks from the merger are still open: removing three retired channels, and disconnecting the old team's Slack workspace.

Some background first. We are a Claude Enterprise organization, and our Terraform configuration manages Claude Tag through the Claude Tag API, which is in beta. Last quarter people's edits kept undoing the values that Terraform set. Read-only mode is the organization setting intended for that problem, so we turned it on.

The mode affects both tasks. While it is on, claude.ai refuses a person who sets up or removes a channel in the administrative settings, and it refuses a person who disconnects a Slack workspace. The Claude Tag read-only mode rules list exceptions, so read them before you plan the channel removals.

For the workspace, Terraform is no help. The Claude Tag API cannot disconnect a workspace, so an organization owner has to turn read-only mode off before it can be done. I asked Mei, who is an owner. She will use the **Advanced** tab of Claude Tag's **Slack** page at https://claude.ai/admin-settings/claude-tag/channels/slack?scopeTab=advanced, since claude.ai is the only place where the mode is controlled.

Agree on a time with her, and ask her to turn the mode back on straight after the disconnect. While it is off, it refuses no manual change from anyone. You can't confirm its state with an API call, so ask Mei to check the tab.